The top-level `name` in `.claude-plugin/marketplace.json` names a Claude Code plugin marketplace, the JSON catalog that users install plugins from. It should be something other authors are unlikely to pick, because a user can't have two marketplaces with the same name. In the file below, `your-marketplace` is a placeholder to replace with such a name.

```json
{
  "name": "your-marketplace",
  "owner": { "name": "Your Name" },
  "plugins": [
    { "name": "deploy-helper", "source": "./" }
  ]
}
```